The beta Skills namespace of the Claude SDKs, `client.beta.skills`, has a cutoff release in each language. From that release on, it omits the `skills-2025-10-02` header and returns the same shapes as the non-beta `client.skills`.

| SDK | First release |
| --- | --- |
| C# | 12.44.0 |
| Go | 1.68.0 |
| Java | 2.59.0 |
| PHP | 0.45.0 |
| Python | 1.2.0 |
| Ruby | 1.67.0 |
| TypeScript | 0.122.0 |

Releases older than these are typed to the beta shapes of the Skills API. Agent Skills code that depends on those types should stay on an older release until it migrates.